**Can I turn on telemetry export for the whole team by committing the variables to the `env` block in `.claude/settings.json`?**

No. The `env` block is the settings key that holds environment variables, and Claude Code restricts what project-level files can put there. A telemetry export variable in the `env` block of shared project settings (`.claude/settings.json`) doesn't take effect, and neither does one in project local settings (`.claude/settings.local.json`).

The only exception is a few off values, which are honored from those files. If you committed an export variable and nothing changed for you or your teammates, this restriction is a likely reason: the file can load without errors and still be unable to set that value.